A brewery's inventory service listens on port 8443. The developer stored its token for Claude, with the right hostname and path, but the service keeps seeing unauthenticated calls.

For a Bundle credential added through the Claude Tag API (beta, Claude Enterprise only), three conditions decide whether it applies. The host of Claude's request must match `allowed_hosts`, the list of hosts that get the credential. The path must also match `path_prefixes`, which covers every path by default. And the request has to be HTTPS on port 443.

Port 8443 fails the last test, and the API refuses a host entry that carries a port. The brewery needs the service reachable over HTTPS on 443. The HTTP method plays no part in matching: a credential added this way applies to reads, writes and deletes alike.